**Q: Our OpenTelemetry destination at Anthropic shows as disabled. Is there any way to tell whether somebody switched it off or the API did?**

Look at `state.disabled.reason` in the `anthropic_telemetry_destination` data source of Anthropic's Terraform provider. This read-only attribute says whether a caller or the API disabled the destination and, when the API did, why. It has four nested options: `caller`, `invalid_address`, `redirect` and `sustained_failure`. Terraform does not change the destination's `state`, so after the API disables a destination, enabling it again is done in the Console or through the API.